On Saturday morning of a hackathon, Mateo has an idea for a shared shopping list, an empty folder, and a decision to build on Convex. He does not know what to type first or which starting template suits him.

The `start_convex_app` tool in the Convex connector for Claude is meant for this moment. It exists for starting a Convex app, and it returns three things: a scaffold command, which sets up the initial project structure; template recommendations; and setup steps. Together these answer what to run, what to start from and what to do next. The tool hands back instructions and does not execute commands, so Mateo copies the scaffold command into his own terminal, runs it, and follows the setup steps himself.